**Q: I'm new to Cursor. Someone told me Tab is one of its oldest features and that it guesses what you'll do next. True?**

That is accurate. Co-founder Michael Truell described Tab to Anthropic as one of Cursor's earliest features, and said it "predicts the next set of things a programmer is going to do across a codebase." The prediction, in his description, spans the codebase. Truell brought Tab up while discussing the Anthropic API features that had mattered to Cursor. Having access to fast versions of Anthropic models, he said, had been big for making coding agents useful, and he included Tab among the things that benefited from that access.